Retries made by client-side fallback carry the original request's settings to the fallback model. Client-side fallback is beta SDK middleware on Claude Platform that resends a refused request to models the developer lists. A fallback model might not accept everything the original request set, and when it doesn't, the retry fails with a 400 error. A common cause is the fast mode setting:

```
speed: "fast"
```

On the fallback entry (that model's item in the list), give the field named in the error another value, or `null` to remove it.